Access Transparency records, through the Compliance API, access to your data by Anthropic personnel, within the limits of what the feature covers. In the organization carrying traffic for your Enterprise Frontier Safeguards (EFS) customers, it turns on one workspace at a time and stays on permanently. The remaining workspaces get no records unless Access Transparency is already on organization-wide. This holds on Claude Platform, Claude Platform on AWS, and Claude Models on Google Cloud (Anthropic managed).